Engineers implementing a feature from a Claude Design prototype can skip screenshots and build from the design itself. The tool for this is Claude Code, which opens the prototype so that the work starts from the real artboards (one per screen) and the components inside them. Clear names on artboards and components help, since Claude Code reads those names in the design.